**Q: As someone who usually locks down outbound traffic, I was surprised that the Chat SDK × Managed Agents quickstart lets its sandbox reach any site. Why, and should I keep that?**

The quickstart's `skill.md` reasons that networking posture follows what is in the sandbox. Its environment uses unrestricted egress, meaning open outbound network access, because the sandbox holds no secrets and no shell (bash is disabled), so a hostile page has nothing to steal or run. It does name a residual risk that is real for any web-researching agent: a fetched URL could encode chat content. Its advice is conditional. If your fork handles sensitive conversations, switch the Claude Managed Agents environment to `limited` networking with an allowlist.